**Step order for tearing down a classic project full of chats**

*Hey, we have an old classic project with dozens of chats from several people. What sequence of Compliance API calls removes it on Claude Enterprise?*

Delete project returns 409 while chats remain attached, so clear them first:

1. Get user IDs from List organization users.
2. List the project's chats. The `project_ids[]` filter requires at least one `user_ids[]` value.
3. Delete each chat, or move it out of the project in claude.ai.
4. Retry the project delete.

```
GET /v1/compliance/apps/chats?user_ids[]={user_id}&project_ids[]={project_id}
DELETE /v1/compliance/apps/chats/{claude_chat_id}
```

Deleting a chat is permanent and also deletes its messages and attached files, so move any chat that you want to keep. The delete calls need `delete:compliance_user_data` on the Compliance Access Key.